**Naming a plugin's server in an `mcp_tool` hook**

The `server` field of an `mcp_tool` hook in Claude Code expects a configured server name. When the target is a Model Context Protocol (MCP) server that ships inside a plugin, the value combines the word `plugin`, the plugin's name and the server's name, separated by colons:

```
plugin:my-plugin:database-tools
```

Other places that ask for a configured server name take the same value, because plugin-bundled servers register under the scoped name `plugin:<plugin-name>:<server-name>`.